**Post-incident review: report generator rejected after an advisor upgrade**

*Background.* A report generator calls the Claude API with Claude Sonnet 5 (`claude-sonnet-5`) as the executor, the request's top-level model that writes the report. It uses the advisor tool (beta, server-side), through which a second model supplies planning guidance.

*What happened.* A release switched the advisor to Claude Opus 5.6:

```json
{"type": "advisor_20260301", "name": "advisor", "model": "claude-opus-5-6"}
```

Every request then failed with `400 invalid_request_error`.

*Investigation.* The on-call engineer first looked for a typo. The entry was correct: this tool's type string is `advisor_20260301` and its `name` is `advisor`.

Two advisor conditions produce this 400, and the engineer checked both.

1. **An invalid pairing.** The advisor has to be at least as capable as the executor, and the two must form a valid pair. `claude-opus-5-6` is a valid advisor for a `claude-sonnet-5` executor, which ruled this cause out.
2. **An unmet data retention requirement.** Some advisor models require data retention, and the API rejects them for an organization that doesn't meet the requirement. Claude Opus 5.6 is such a model, and our organization didn't meet it.

*Fix.* For an organization in that position, the replacement advisor is Claude Opus 5.5, which is also a valid pair for `claude-sonnet-5`:

```json
{"type": "advisor_20260301", "name": "advisor", "model": "claude-opus-5-5"}
```

*Follow-up.* The release checklist now has two questions for any change of advisor model: whether the new model pairs validly with the executor, and whether it requires data retention that the organization doesn't meet.